A founder wants just two numbers for each token in each company wallet: what it cost and how much profit or loss was realized. He also notices that one row has no detail at all.

In TRES Finance's `assetBalance` query, which the tres-cost-basis skill of the TRES Finance plugin for Claude Code uses for per-asset results, two top-level shortcuts supply his numbers. `assetFifoCostBasis` is the total cost basis for the asset-wallet pair, and `totalProfitLoss` is the total realized P&L.

```graphql
results {
  assetFifoCostBasis
  totalProfitLoss
  costBasis {
    cogs
    proceeds
  }
}
```

The nested `costBasis` object holds the full detail, including `cogs` (cost of goods sold for disposals) and `proceeds`. It is null if cost basis has not been calculated, which explains the founder's empty row.